Over several months, a developer at a museum has grown a Python module that fetches updates from the agent writing exhibit captions. It has its own retry counter and timeout tweaks, and it still freezes now and then.

For receiving Claude Managed Agents events, the Python SDK's methods are preferred over such a hand-rolled raw HTTP loop, because they handle timeouts and retries sensibly. There are two, matching the two ways of fetching events:

- `client.beta.sessions.events.stream()` receives events in real time as Server-Sent Events.
- `client.beta.sessions.events.list()` reads the paginated event list.

The freezes have a plausible source in his raw approach. Timeouts in `requests` and `httpx` apply per chunk and reset with each arriving byte, so a trickling response can block forever. He can use the stream method for the live caption preview and the list method for reviewing finished sessions.